**`CLAUDE_CODE_WORKFLOW_MAX_CONCURRENT_AGENTS`**

`CLAUDE_CODE_WORKFLOW_MAX_CONCURRENT_AGENTS` sets how many agents one Claude Code workflow run executes at the same time. Valid values run from `1` to `256` in plain digits. A number outside that range, or any other spelling, keeps the default of up to 16 agents (fewer when fewer CPUs are available).

```bash
export CLAUDE_CODE_WORKFLOW_MAX_CONCURRENT_AGENTS="32"
claude
```

Raising the number increases memory use, because the transcript of each running agent stays in Claude Code's memory. The environment variable requires Claude Code v2.1.269 or later.